Aisha, a team lead, suspects that some long Claude Code sessions run with looser approval settings than the team agreed on. She has been surveying developers, but they can't say how the helper agents Claude Code starts were checked.

The telemetry records it. On Claude Code's `tool_decision` OpenTelemetry event, the `permission_mode` attribute shows which permission mode each tool call was checked in. This includes calls made by subagents, so work Claude Code delegates is covered along with the main conversation.

Aisha queries `permission_mode` together with `session.id`. Grouping the events by `session.id` lists every mode used to check tool calls in a given session, and from there she can find the sessions that don't match the team's agreement.